**From bars to something I can say out loud**

*The scenario charts Claude made are clear to me, but my board won't want a tour of stacked bars. Can it give me talking points?*

Yes. Once Claude has drawn your budget scenarios in a Claude app chat, ask it for one sentence per scenario that states the real tradeoff rather than repeating the figures. The bars show the shape, while the board needs words. A prompt like this does it:

```
For each of the three scenarios, write me the one sentence I'd say to the board. The real tradeoff, not the numbers.
```

You end up with three lines to walk in with.